An organization that wants to run Claude Managed Agents on its own server has to ask for access, and the request goes to its Anthropic account team. Suppose a developer plans to deploy the self-hosted server and configure its alert emails, but none of their Claude Console organizations has access yet. Their first step is to contact the Anthropic account team and request self-hosted Claude Managed Agents.